Counting web lookups per conversation seemed simple to a developer building a usage dashboard for a travel operator, but chats where Claude handed work to a helper show suspiciously low numbers.

That helper is a subagent, to which Claude delegates work when a chat continues in a session in the cloud. Get chat messages, in the Claude Compliance API for Claude Enterprise, includes three things about it: the delegation, its result, and the files and artifacts that the subagent creates or sends. The subagent's other tool calls, connector and web calls included, are in the remote session transcript instead.

Reading that transcript improves the count, with two limits. The calls there aren't marked as belonging to a subagent, so the dashboard can't label them that way. Calls made inside a skill, or inside another subagent that a subagent runs, are not always returned, so totals may run low.